A user profile is created by a company for its end customers, the customers it serves with Claude, and the profile's ID goes on their requests. Neither step depends on the terms that a company accepts to offer zero data retention (ZDR). You can create profiles and send their IDs before you accept those terms, or without ever accepting them. Profiles alone don't make an end customer eligible for ZDR, though. Offering ZDR in promptable offerings still requires accepting the terms and checking which end customers are eligible.